**Ultrareview authentication**

Ultrareview, the research preview cloud code review in Claude Code (`/code-review ultra`), requires authentication with a claude.ai account. The reason is that it runs as a cloud session on Anthropic's infrastructure. To switch over from an API key:

1. Unset `ANTHROPIC_API_KEY`, or any other credential that takes priority over a `/login` sign-in.
2. Restart Claude Code.
3. Run `/login` with your claude.ai account.